The `injection failed` reason (HTTP 502) in Claude Tag's federated agent access can end after the connection name. It can also continue, saying that the sign-in was refused, that no identity token was issued, or that the connection isn't available in this channel. The name can be missing, for example where Claude has channel-only access. For no token issued or an unavailable connection, do what the reason says or check where the connection applies; guest or shared channels have their own causes. For other reasons, if the connection works in other channels, first check that your rule allows this channel's agent.